**Anthropic's government announcement of September 30, 2026**

Two release stages appeared in the article that Anthropic published on September 30, 2026. Early access was the stage given for Claude for Microsoft 365 and for Claude Code CLI. General availability was the stage given for the product named in the headline, which read "Claude for Government is now generally available".